**My understanding is that siege in the math-proof plugin keeps useful partial theorems even after it abandons the approach that produced them. True?**

True, from round ESC_ROUND on. The `/math-proof:siege` judge then keeps a summary section named "Standing results". It lists, each with its locator (the reference to where the result came from), every PROVED ledger line of three kinds: a theorem about the problem in general, covering all parameters; an exact reformulation or reduction of the goal to a named simpler or classical statement; or a complete solution of a natural special case. Entries are never dropped. One that no longer serves the main approach is marked 'not on the current line', because the final document is built around these results if the goal is not reached.